**Decision guide: an engineering or finance pilot, and when to change course**

Anthropic's Enterprise AI Transformation Guide names a Claude product as an example for two business functions where companies run AI pilots. These questions help in choosing between them and in judging how users respond.

**Is the pain point in software development?** Consider an engineering pilot. The guide says that software development lifecycles change fundamentally as agentic coding solutions like Claude Code help with code generation, reviews and debugging. Such tools also assist with more robust tasks, including feature prototyping and code migrations.

**Is the pain point in analysis, reporting or forecasting?** Consider a finance pilot. With agentic tooling like Claude for Financial Services, the guide says, finance functions streamline analysis, automate reporting and improve forecasting accuracy.

**Do you need to know whether people are using the tool?** Use adoption metrics, which track how many users engage with AI tools and how frequently. Daily active users, feature utilization rates and session frequency across different departments are the guide's examples.

**Do you need to know how the experience feels to users?** Use satisfaction scores, which capture user experience and identify areas that need improvement. The guide points to Net Promoter Scores (NPS), task difficulty ratings and willingness to recommend the tool to colleagues.

**Has week 12 arrived without results?** Adding more weeks is probably the wrong response. The guide warns against extending pilots indefinitely and says that a company in this position likely needs to adjust its approach or its use case, not its timeline.